**What happens in desk_agent if the model keeps chatting instead of calling tools, or just runs on too long?**

The loop rules for desk_agent, the eval behind the Claude Cookbooks latency cookbook, cover both. An attempt is allowed `TURN_CAP` model calls, which is 16, and on the last turn before that cap every tool result carries `TURN_CAP_MESSAGE`. The first time a turn contains text but no tool call, the loop sends `NUDGE_MESSAGE`; if it happens again, the attempt ends without an answer. When a turn does include a call to a recorder, the tool that finishes a task, the first recorder call counts as the answer. The notebook additionally marks a reply wrong if it is refused or cut off at `max_tokens`.